A `web_fetch` entry in a Claude Messages API request starts from two fields: a versioned `type` such as `web_fetch_20250910`, and `"name": "web_fetch"`. Six optional parameters can accompany them: `max_uses`, `allowed_domains`, `blocked_domains`, `url_sources`, `citations` and `max_content_tokens`. The two domain lists cannot be used together. Newer versions accept two more options, namely `use_cache` from `web_fetch_20260309` onward and `response_inclusion` from `web_fetch_20260318` onward.

```json
{
  "type": "web_fetch_20250910",
  "name": "web_fetch",
  "max_uses": 10,
  "allowed_domains": ["example.com", "docs.example.com"],
  "citations": { "enabled": true },
  "max_content_tokens": 100000
}
```